To compare draft quality, the developer of a grant-writing assistant wants to run one test set through every Claude Opus 5-series version, but he is unsure how many exist and what each is called. The Claude API has three current ones. Their aliases, the short identifiers used to name a model, are `claude-opus-5-6` for Claude Opus 5.6, `claude-opus-5-5` for Claude Opus 5.5 and `claude-opus-5` for Claude Opus 5.

Each of the three is Active, with a 1M-token context window and 128K max output tokens. A long test document that he sizes against those limits faces the same stated ceilings on all three. He can check the live record for any of them through the Models API over raw HTTP:

```bash
curl https://api.anthropic.com/v1/models/claude-opus-5-6 \
  -H "x-api-key: $ANTHROPIC_API_KEY" \
  -H "anthropic-version: 2026-10-21"
```